**Q: A colleague told me Adalat AI's CEO thinks that saving judges just half an hour a day would matter across India's whole court system. Did he really say that?**

Yes. Utkarsh Saxena, co-founder and CEO of the legal-tech nonprofit Adalat AI, said in Anthropic's case study: "Even saving 30 minutes a day per judge, multiplied across 4,000+ courtrooms, is equivalent to adding hundreds of judges to the system without hiring a single one." His argument rests on multiplication, since a small daily saving repeated over more than 4,000 courtrooms adds up to the working time of hundreds of judges. The case study puts the remark next to India's judge shortage, roughly 20 judges per million people against 150–200 in developed countries.